For its change log, a solar-panel installer wants a line recording exactly which of Claude's host rules was removed. The current script deletes the rule and then lists everything again to work out what disappeared.

The delete call in the Claude Tag API already confirms it. With the Python SDK, pass the domain entry's ID and its Bundle's ID:

```python
client = anthropic.Anthropic()

deleted = client.beta.organization.claude_tag.bundles.domains.delete(
    "apr_01Tk7mWb4XcQ9dF2yLs8Vn3e",
    bundle_id="capp_011CZkZjLP1cWxj5EtMmdgbq",
)

print(deleted.bundle_domain_id)
```

The confirmation looks like this:

```json
{
  "type": "bundle_domain_deleted",
  "bundle_domain_id": "apr_01Tk7mWb4XcQ9dF2yLs8Vn3e"
}
```

The script can write `deleted.bundle_domain_id` straight to the log. A domain entry allows or blocks Claude's requests to hosts, and removing either kind can widen Claude's access, because the environment might permit what the entry stopped. The API is in beta for Claude Enterprise organizations only, and deletion needs the `write:claude_tag` scope.